**Q: Since billing goes through AWS, I wrote a helper that prepends `anthropic.` to every model name. Good idea?**

Remove the helper if the target is Claude Platform on AWS. Its model IDs are identical to those of the first-party Claude API, with no `anthropic.` prefix and no Bedrock-style ARNs. Claude Sonnet 5.6 is simply `claude-sonnet-5-6`, and Claude Haiku 4.5 is `claude-haiku-4-5`.

In Python, the plain ID goes straight into `model`:

```python
from anthropic import AnthropicAWS

client = AnthropicAWS()

message = client.messages.create(
    model="claude-haiku-4-5",
    max_tokens=1024,
    messages=[{"role": "user", "content": "Name three rivers."}],
)
```

Claude Platform on AWS is a separate offering from Amazon Bedrock. Anthropic operates it, while AWS provides authentication, access control and billing integration.